**Questions and answers: controlling cost on Claude Opus 5 agents**

*Can I switch thinking off to save tokens?*
Only at some effort levels. Claude Opus 5 thinks by default, meaning it reasons before its visible reply, and disabling that is allowed at effort `high` or lower. Sending `thinking: {"type": "disabled"}` together with `xhigh` or `max` effort yields a 400 error.

*What can go wrong in an agent loop with thinking off?*
Now and then Claude Opus 5 types a tool call into its reply and emits no structured `tool_use` block. Nothing runs even though the turn ends normally, and the leftover text in the history influences later turns. This happens most on workloads with heavy tool use, search being one example. Keeping thinking on and choosing a lower effort level is the primary mitigation.

*How do I put hard limits on subagents?*
Subagents are extra agents the model launches for parts of a task. In Claude Code or the Claude Agent SDK, use the environment variables `CLAUDE_CODE_MAX_CONCURRENT_SUBAGENTS` and `CLAUDE_CODE_MAX_SUBAGENT_SPAWN_DEPTH`, plus the SDK's `max_budget_usd` option, which TypeScript calls `maxBudgetUsd`. These are absent from older Claude Code releases, so update Claude Code and any pinned SDK before running Claude Opus 5.

*Is "double-check your answer" worth keeping?*
No. Claude Opus 5 finds and fixes its mistakes well without being asked. Re-check instructions, including "re-verify before responding," compound with that habit and raise cost with no improvement in results.